**How a call finds its way to the browser or to the desktop**

With a browser instance and a desktop instance sharing one `tools` list, something has to decide which of them executes a given call. In Claude's Python and TypeScript SDKs, where both toolsets are in beta, the tool runner (the helper that runs the agentic loop) makes that decision. Calls marked `browser` are delivered to the browser instance, and calls marked `computer` are delivered to the desktop instance. The marker, present on every call, is `toolset_name`.